# A pairing session: one Go request, three generations of Claude Opus

Priya and Marek maintain a release-notes generator written with the Anthropic Go SDK. Its `anthropic.MessageNewParams` sets `Model`, `MaxTokens` and `Messages`, and nothing about thinking (Claude's internal reasoning) or effort (the cost-quality setting).

**Marek:** This ran on Opus 4.8 for months. If we move it to Claude Opus 5 and touch nothing else, it behaves the same, right?

**Priya:** It doesn't. On Opus 4.8 and 4.7, leaving `Thinking` out meant no thinking. Claude Opus 5 has it on by default, so the omission gives you adaptive thinking, where Claude picks when and how much to reason. Sending the adaptive union explicitly is equivalent.

**Marek:** And if we go straight to `"claude-opus-5-6"`?

**Priya:** Thinking is always on there, as on Sonnet 5.6 and Opus 5.5. The default effort shifts too. Opus 5 defaults to `high`, while Opus 5.6, Sonnet 5.6 and Opus 5.5 default to `medium`. If we want a particular level, we set `Effort` under `OutputConfig`.

**Marek:** I tried Opus 5.6 yesterday and logged the thinking text. It was blank, so I assumed nothing happened.

**Priya:** Blank text is the display default. It is omitted on Opus 4.7+, Sonnet 5+, Fable 5/5.1/5.2 and Mythos 5/5.1/5.2. You have to ask for a summary:

```go
adaptive := anthropic.ThinkingConfigAdaptiveParam{Display: anthropic.ThinkingConfigAdaptiveDisplaySummarized}
// in anthropic.MessageNewParams:
Thinking: anthropic.ThinkingConfigParamUnion{OfAdaptive: &adaptive},
```

**Marek:** So on Opus 5.6 the union isn't needed to make it think, but it carries the `Display` setting.

**Priya:** Right, and that is our reason to send it.